January 4, 2027 is the date by which administrators of Claude for Government and Claude Desktop on third-party (3P) should finish updating servers that support only older encryption methods. If the changelog or the in-app notice gives a different date, January 4, 2027 is the one that counts. It shouldn't be applied to hosts used for SSH remote sessions, which are covered by their own notice with other dates and requirements. The deadline belongs to the Claude Desktop notice "Claude may stop connecting to some older servers".